# Troubleshooting: surprises after moving to Claude Code 2.1.118 or 2.1.119

Both versions were released on April 23, 2026. The symptoms below trace back to intended changes in them.

**Symptom: tool search is off on Vertex AI.**
Cause: Claude Code 2.1.119 disabled tool search by default on Vertex AI in order to avoid an unsupported beta header error.
Action: opt in with `ENABLE_TOOL_SEARCH` if you want it, remembering why the default was changed.

**Symptom: the `/model` picker shows different names or descriptions behind a gateway.**
Cause: from 2.1.118, the picker honored the `ANTHROPIC_DEFAULT_*_MODEL_NAME` and `ANTHROPIC_DEFAULT_*_MODEL_DESCRIPTION` overrides when a custom `ANTHROPIC_BASE_URL` gateway is in use.
Action: inspect those environment variables and change the values you do not want.

**Symptom: a plugin did not auto-update.**
Cause: another plugin may hold it back with a version constraint.
Action: open `/doctor` or the Errors tab of `/plugin`. Version 2.1.118 started reporting such skips in both places.

**Symptom: a plugin pinned by another plugin did update.**
Cause: 2.1.119 let plugins under another plugin's version constraint auto-update to the highest git tag that still satisfies the constraint.

**Symptom: in vim mode, Esc no longer brings back a queued message.**
Cause: 2.1.119 stopped Esc in INSERT from pulling a queued message into the input.
Action: press Esc again when you want to interrupt.

**Symptom: `v` and `V` now start a selection in vim mode.**
Cause: 2.1.118 added visual mode (`v`) and visual-line mode (`V`), with selection, operators and visual feedback.